**Password and SSH prompts that block fetching a cloud session's branch**

If your remote normally asks for a password, a key passphrase, or approval of an unfamiliar SSH host, fetching a Claude Code cloud session's branch will fail without showing you the prompt. After such a failure, checkout succeeds only when the branch is already in your local clone. The passphrase and new-host cases can be prevented: add your key to `ssh-agent`, then do one manual `git fetch` so that the host gets recorded. This preparation matters because the fetch inside `claude --teleport` never pauses for terminal input.